**Why a healthy tunnel can refuse the new client**

One host briefly runs two tunnel clients while a Docker Compose install of a Claude Enterprise MCP tunnel moves to a new connect token: the old one keeps serving as the new one starts. That overlap requires the tunnel to have room under its tunnel client limit. When the check on the new client prints `at capacity`, the switch goes to recovery, and the cause must be corrected before another try. The instructions for that message are named "The tunnel is at capacity".